`tag_key_not_list` is an error code, sent with HTTP status `400`, from the Claude Admin API's Add Project Tag Value endpoint. It appears when the project tag key's `allow_any_value` is `true`. Such a key accepts any value, so the API neither lists its values nor adds values to it. An owner can switch the key to a list in claude.ai's settings. Project tags in the Admin API are in beta for eligible Claude Enterprise organizations.